**Q: I put a try/catch around `$next($request)` in my PHP middleware to catch API errors like a 429 or 500, but the catch never fires. Why?**

`$next` doesn't throw on an error status. In Anthropic PHP SDK middleware, which is your code wrapped around each HTTP request, `$next` gives back a response whatever the HTTP status is. The SDK's typed exceptions, the subclasses of `Anthropic\Core\Exceptions\APIException`, are raised for an error response only once the entire middleware chain has returned.

Look at the response that `$next` returns instead of waiting for an exception. This ordering means a middleware can examine a 4xx or 5xx response, or return a different response in its place, before the SDK reacts to it.